An identity administrator wanted colleagues to pull a list of Okta users on demand and see the results on screen in a CrowdStrike Falcon app. She was unsure how to phrase such a request to Claude or how much detail it needed.

The listing for the CrowdStrike Falcon Foundry plugin gives an example prompt that fits her case:

```
Create a Falcon Foundry app with an Okta API integration. Share its listUsers endpoint with Falcon Fusion SOAR. Create a workflow to list users on demand, and a UI extension that displays the results.
```

It asks for four things: the Okta API integration, the `listUsers` endpoint shared with Falcon Fusion SOAR, an on-demand workflow, and a UI extension for the output. Claude breaks a request like this into capabilities and scaffolds each with the Foundry CLI.